**Q: We manufacture in China and sell in the EU. What will the ip-legal fto-triage skill tell us about its own limits?**

When non-US jurisdictions are in scope, the freedom-to-operate triage skill in Anthropic's claude-for-legal repository has Claude say: "This analysis uses the US claim-charting framework. A product manufactured in China and sold in the EU needs CNIPA and EP analysis, not a US claim chart. I can flag the issues a US analysis surfaces, but the infringement and validity calls require [jurisdiction]-specific review." CNIPA is China's patent authority, EP refers to European patents, and the bracket stands for the jurisdiction concerned. In your case the triage can point out issues, while decisions on infringement and validity need review specific to each jurisdiction.